The **revocation rule** for cleaning up after a wrong Claude Enterprise MCP tunnel domain or ID has two parts. A certificate authority (CA) is revoked only on the wrong tunnel, meaning the other tunnel that the install was mistakenly tied to. Even there, each token or CA that one of that tunnel's installs still uses is kept. For research preview tunnels, the cleanup instructions cover release 3.0.0 or later only.